A sales operations analyst has a week of customer calls behind her and wants to look back through what was said, along with the summaries and recordings those calls left. She works in Claude with the partner-built Zoom plugin from Anthropic's knowledge-work-plugins GitHub repository and wonders which part of it suits the job.

The plugin's zoom-mcp skill answers this in its transcript-retrieval example. It says to use the Zoom MCP server, one of the connectors bundled with the plugin, for three goals: searching meeting content, retrieving assets linked to a meeting, and fetching recording-oriented resources after a meeting. Her task touches all three.

Before using the bundled servers, she exports a bearer token, as the plugin's README instructs:

```bash
export ZOOM_MCP_ACCESS_TOKEN="your_zoom_user_oauth_access_token"
```